A PocketSmith user who wants to search and categorise transactions, track budgets, analyse spending trends, forecast net worth or monitor cashflow by asking Claude in plain language needs Claude to be able to reach their live data in that personal finance software. The connector in the Claude marketplace that provides this link, described by PocketSmith as giving full secure access, is called PocketSmith Complete Access.